An analyst at a family office has been asked how much cash the family may still owe to its private funds, how much has come back, and what those positions are currently valued at. The figures sit across several funds, and she wants one picture.

Addepar's MCP connector for Claude helps users understand alternatives exposure across four things: capital calls, distributions, NAVs (net asset values) and unfunded commitments. Together these address money requested by funds, money paid out by them, valuations and amounts still committed. She can put the question to Claude in plain words, and the answer rests on her firm's Addepar data. Among the connector's tools are `get_private_fund_cash_movements`, `get_upcoming_private_fund_capital_activity` and `get_exposure`.